**Retrying an upgrade of self-hosted Claude Managed Agents**

After an upgrade fails, an operator may wonder whether starting the new release once more could do harm by running the schema change twice. Repeating it is safe for self-hosted Claude Managed Agents. Look through the logs to find what went wrong and correct it first. Then launch the new release another time, and the database migration can run again.